**Allowing or blocking Code Mode in Claude Code**

An organization that wants to block Claude Code's experimental Code Mode does so from managed settings, by setting `CLAUDE_CODE_EXPERIMENTAL_CODE_MODE` to `0`. Elsewhere, `0` simply keeps the feature off, while `1` makes sessions start in Code Mode, subject to its version and account requirements. Placement matters, because some settings files don't count for the variable. The managed settings entry for blocking looks like this:

```json
{
  "env": {
    "CLAUDE_CODE_EXPERIMENTAL_CODE_MODE": "0"
  }
}
```